**Get, Update and Archive Federation Issuer (Claude API)**

Get Federation Issuer, Update Federation Issuer and Archive Federation Issuer act on one issuer, identified by `federation_issuer_id` in the path. Get and Update share a path, while Archive appends `/archive`:

```
GET  /v1/organizations/federation_issuers/{federation_issuer_id}
POST /v1/organizations/federation_issuers/{federation_issuer_id}
POST /v1/organizations/federation_issuers/{federation_issuer_id}/archive
```

All three Claude API operations require an OAuth access token with the `org:admin` scope. Admin API keys are not accepted.